**I've already hooked a few data sources up to Claude. If I add the Pitch plugin, do I have to paste all that material in again for it to make a deck?**

According to Pitch's listing in the Claude marketplace, no. The listing says the plugin builds on-brand decks directly from Claude, "pulling from the context you’ve already connected." Pitch, a plugin for creating, editing and sharing presentations, draws on what is already connected to Claude when it builds a deck. For the on-brand part, the listing says Pitch creates whatever you describe in your template's style.